Someone at a travel-booking startup adopted a prebuilt blog-scanning agent months ago and renamed it "Search infra watch." A new hire reading its definition wants to know which starter it grew out of, since the display name no longer says.

If the agent began as the Field monitor quickstart in Claude Managed Agents and the frontmatter was otherwise left intact, the answer is near the bottom of the YAML block in `agent.md`. The template tags itself through the `metadata` key, which holds one entry:

```yaml
metadata:
  template: field-monitor
```

This tag is a separate key from `name`, which in the original reads `Field monitor`. The value `field-monitor` is also the quickstart's console key, so the new hire can match the agent to the template that scans software blogs for a topic and writes a weekly what-changed brief.